Task 3 of the initiating-coverage skill in Anthropic's financial-services repository tells Claude to format the sensitivity table of WACC (weighted average cost of capital) against terminal growth rate as a heatmap. High prices per share are green, values shade through yellow, and low prices are red. In the workflow's illustrative table, price per share goes up as WACC goes down and as the terminal growth rate goes up.